The editor of a community newsletter writes short descriptions of each picture by hand for readers who cannot see them. A volunteer who knows some Python offers to draft these with Claude and LlamaIndex, but is unsure how to send an instruction and a picture in one request.

The `complete` method of LlamaIndex's `AnthropicMultiModal` class takes both. The Claude Cookbook "Multi-modal" notebook (March 8, 2024) even uses an alternative-text prompt:

```python
from llama_index.core import SimpleDirectoryReader
from llama_index.multi_modal_llms.anthropic import AnthropicMultiModal

image_documents = SimpleDirectoryReader(input_files=["prometheus_paper_card.png"]).load_data()
anthropic_mm_llm = AnthropicMultiModal(max_tokens=300)

response = anthropic_mm_llm.complete(
    prompt="Describe the images as an alternative text",
    image_documents=image_documents,
)
print(response)
```

The instruction goes in `prompt`, and the loaded images go in `image_documents`. Calling `print(response)` shows the generated description. The volunteer points the reader at a newsletter photo and hands the printed text to the editor.